**My Bash status line cache checks file age with the macOS `stat` first and the Linux one as a fallback. It breaks on Linux. Surely the order of `||` fallbacks doesn't matter?**

Order matters in this case. To read the cache file's last-modified time portably in a Claude Code status line script, use this sequence:

```bash
stat -c %Y "$CACHE_FILE" 2>/dev/null || stat -f %m "$CACHE_FILE" 2>/dev/null || echo 0
```

`stat -c %Y` is the Linux form and `stat -f %m` is the macOS form, with `0` as the final fallback. The Linux form has to come first. On Linux, the macOS form prints a filesystem report to stdout before it fails. The surrounding command substitution would capture that report along with the timestamp, and the age arithmetic would break.